**Workspace fields on `FederationRule`**

`applies_to_all_workspaces`, `workspace_id` and `workspace_ids` are the three workspace fields in the `FederationRule` object returned by the Claude API's Update Federation Rule endpoint. The first is a boolean, the second a single string, and the third an array of strings. For rules enabled via `workspace_ids` or `applies_to_all_workspaces`, the target service account must be a member of the workspace (it is implicitly a member of the default workspace). Rules with only the legacy `workspace_id` binding do not enforce this.

```json
{
  "applies_to_all_workspaces": true,
  "workspace_id": "workspace_id",
  "workspace_ids": [
    "string"
  ]
}
```